Having seen Claude show a weather display and a recipe card, a physics tutor named Henrik assumes it has a short catalog of ready-made formats. His topic, how a pulley system shares a load, surely isn't among them, so he nearly gives up on getting a picture.

He is thinking of data display widgets, which present real-world weather and recipe data. Custom visuals in Claude work differently. They don't pull from a fixed data source. Claude generates the layout, the logic and the interactivity specifically for the question being asked, building the diagram, chart or interactive element from scratch in the conversation.

So Henrik simply asks how the pulley system works, and Claude may answer with a visual made for that question when it explains things better than text. Custom visuals are in beta and available only on web and desktop.